An engineer at a legal-research startup feeds very long case files to Claude and wants to know how much of September's spend fell into the long-prompt pricing band. So far he has been estimating from his own logs.

The Get Cost By Dimension endpoint of the Claude API, which is in beta, reports this directly. Adding `context_window` to `group_by[]` fills `group.context_window` with the context-window pricing tier, either `"0-200k"` or `"200k-1M"`. The call needs an Admin API key or a key with the `read:analytics` scope.

```bash
curl -G https://api.anthropic.com/v1/organizations/analytics/cost \
    -H 'anthropic-version: 2026-10-21' \
    -H 'anthropic-beta: analytics-usage-cost-2026-08-24' \
    -H "Authorization: Bearer $ANTHROPIC_API_KEY" \
    -d 'starting_at=2026-09-01T00:00:00Z' \
    -d 'group_by[]=context_window'
```

Without that grouping the field is null. Even with it, a row can be null when its cost has no context-window tier, as with code execution, so his script should expect a possible third row.